`subject_prefix` is a string matcher in the `match` block of a Workload Identity Federation rule on Claude Platform. Despite its name, it performs an exact, case-sensitive comparison with the JWT `sub` claim. Prefix behavior requires a trailing `*`, in which case `sub` must start with the characters before the `*`. For example, `repo:acme-corp/*` matches any `sub` beginning with `repo:acme-corp/`, whereas `repo:acme-corp/` matches only that exact value.